An action can be blocked again in Claude Code's auto mode even though you just approved it in the terminal. The cause is that auto mode's classifier check runs on the retry too, and approving from the **Recently blocked** tab of `/permissions` creates no permission rule. Letting the command through on a lasting basis takes a different step, which is adding an `allow` rule for it.